**`httpx2`: typo or real package?**

*Anthropic's Python code for refreshing Linked billing tokens imports `httpx2`. Typo? And what do the two timeout numbers mean?*

The name is correct, and `httpx2` comes with the Anthropic SDK. The call that swaps a customer's refresh token for new tokens in Claude Platform OAuth (beta) is:

```python
import httpx2

TOKEN_URL = "https://auth.claude.com/v1/oauth/token"
response = httpx2.post(TOKEN_URL, json=request, timeout=httpx2.Timeout(10, connect=2))
```

`connect=2` allows up to 2 seconds to reach `auth.claude.com`, and `10` allows 10 seconds for an answer. `request` is the dictionary with the refresh token and your client assertion.

Leave automatic retries off this call. A refresh replaces the token that was sent, so a retry that arrives late presents a used token and ends the customer's link.